# Briefing: Ordering Values and Row Metrics for "Get Token Usage By Dimension"

**The endpoint.** "Get Token Usage By Dimension" belongs to the beta organization analytics part of the Claude API. A GET request to `/v1/organizations/analytics/usage` retrieves token usage for a range of dates, split out by dimension.

**Where the usage figures are.** The type `BetaAnalyticsUsageMetrics` is an object, and its content is the token usage of one row. Code that needs to know how many tokens a particular row accounts for works with this type.

**The ordering type.** `BetaAnalyticsUsageOrderBy` is not an object. It is a choice among five fixed strings:

1. `"output_tokens"`
2. `"requests"`
3. `"time"`
4. `"total_tokens"`
5. `"uncached_input_tokens"`

Three of the five strings have tokens in their names: `"output_tokens"`, `"total_tokens"` and `"uncached_input_tokens"`. The remaining two, `"requests"` and `"time"`, do not. All five are written in lowercase, and those made of several words join the words with underscores.

**A detail that is easy to get wrong.** The only value in the set that mentions input is `"uncached_input_tokens"`, and the word "uncached" is part of the string. Anyone writing a validation check or an enumeration for this type needs exactly these five entries.

**Keeping the two types apart.** `BetaAnalyticsUsageMetrics` describes what one row of the usage breakdown contains, while `BetaAnalyticsUsageOrderBy` is the list of five permitted ordering values. Both names begin with `BetaAnalyticsUsage`, matching the endpoint's beta status.